**The four organization examples of the Anthropic Terraform provider, compared**

The `anthropics/terraform-provider-anthropic` repository has four examples for managing an Anthropic organization, all under `examples/organization/`. Every one of them creates a workspace. They differ in what comes with the workspace and in which credentials they accept.

| Example | Created alongside the workspace | Who acts as the service account | Credential |
| --- | --- | --- | --- |
| `quickstart` | One member | Not applicable | `org:admin` profile or Admin API key |
| `federated-ci` | A service account | GitHub Actions workflows | `org:admin` profile |
| `federated-ci-gitlab` | A service account | GitLab pipelines | `org:admin` profile |
| `federated-ci-hcp-terraform` | A service account | HCP Terraform runs on a self-hosted agent | `org:admin` profile |

The first difference is between a member and a service account. In `quickstart`, the new workspace gets a single member. In the three examples whose names begin with `federated-ci` (CI stands for continuous integration), it gets a service account that an automated system can act as.

Credentials are the second difference. Only `quickstart` lists an Admin API key as an option. The three federated examples list an `org:admin` profile alone, so someone who holds only an Admin API key has the listed credential for `quickstart` and not for the others.

Among the federated examples, the choice follows the automation platform. The name without a suffix, `federated-ci`, is the GitHub Actions version. The `-gitlab` suffix marks the GitLab version, and `-hcp-terraform` marks the one for HCP Terraform, which is described for runs on a self-hosted agent.